Anthropic's legal team is named in the guide "How teams at Anthropic use Claude Cowork" as the company's clearest example of skipping rungs of the Claude Cowork adoption ladder, the five levels that the guide says its teams climbed. The guide attributes the shortcut to existing documentation. Because the team's process was already written down in memos and frameworks, it got to a department plugin in a single afternoon.